# Triage notes: three Claude Tag Bundle requests that automation can't fulfill

A platform team fields requests to script Bundle administration. A Bundle is a named set of access, such as connectors, repositories, plugins, credentials and domains, that Claude uses in the Slack channels or workspaces where it is attached. The Claude Tag API (beta, Claude Enterprise organizations only) can attach and detach Bundles and change parts of them. These three tickets fall outside what it offers.

**Ticket 1: "Export the secret from the Support tools credential so we can reuse it."**
Declined. The API has no endpoint that returns a credential's secret. A script can change the credentials that a Bundle has for outside services, but it has no way to read a stored secret back.

**Ticket 2: "Have the nightly job edit the contents of every Bundle we own."**
Partly possible. Certain Bundles can't be changed through the API, and their contents are edited in claude.ai. The job should keep those out of its scope and leave them to a person.

**Ticket 3: "Detach the on-call Bundle from one channel, and add a different Bundle to the on-call channel."**
Both halves are declined. The Bundle of an on-call setup can be neither attached nor detached through the API. Separately, wherever that setup manages the channel or workspace, the API is unable to change attachments.

**Screening future tickets.** Bundles come with rules and limits in three areas: attachment rules, text rules, and the Bundles that the API can't change. Matching a request to one of those areas before writing code shows early whether a script is a workable answer.